**Questions and answers: encoding a security standard as a Claude skill**

These answers follow Anthropic's AI-native SDLC playbook (August 21, 2026), where a skill is a set of written instructions, held in a SKILL.md file, that Claude loads for a matching task.

*Is a security standard a suitable first skill?* It can be. The playbook says to begin with one piece of knowledge that is enforced inconsistently today, and it names a security standard, an API design convention and a brand rule as candidates.

*Who writes it, and from what?* An engineer writes it with Claude's help, working from the policy owner's source of truth. The required infrastructure is a single policy that has a named owner and a written source of truth.

*Is a CLAUDE.md needed first?* No. Having that file helps, but a skill does not depend on it.

*What does the playbook's example cover?* The file `.claude/skills/secure-api-review/SKILL.md` triggers when Claude creates or modifies an external-facing endpoint, reviews API code or generates an OpenAPI spec. It sets four rules. Every endpoint requires the gateway JWT, with no anonymous routes outside `/health`. Request bodies are validated against the OpenAPI schema, and unknown fields are rejected. State-changing endpoints emit an audit event. Fields tagged `pii` never appear in logs or error messages. Its last line reads:

```
Run scripts/check-endpoints.sh and include its output in your summary.
```

*Does the skill guarantee compliance?* It does not. The playbook calls a skill a control, "though an advisory one": Claude becomes likely to apply the policy as code is written, yet no session is forced to comply. Where a policy must always hold, a deterministic mechanism goes behind the skill, for instance a hook that blocks the action or a PR review pass that checks the policy again.